The Claude Team plan and the Claude Enterprise plan share three admin features, according to Anthropic's August 20, 2025 announcement. Both include granular spend caps, self-serve seat management, and usage analytics for Claude Code, which is Anthropic's coding agent. An admin on either plan therefore has all three of these features available.